The OAuth-only endpoints of Anthropic's Admin API are those for service accounts, federation issuers and federation rules. They reject API keys and require an OAuth token with the `org:admin` scope. Requests that create, change or delete a telemetry destination have the same requirement. The default SDK client and the `ant` CLI read such a token from `ANTHROPIC_AUTH_TOKEN`.